**Halving the token price of a Claude eval**

No user is waiting for the answers when you test Claude models on a set of eval cases, so the requests can be handled asynchronously. That opens a way to pay half price for input and output tokens while still running the same Claude models. To get this lower cost for an eval run, submit its requests through the Batch API.